`claude-opus-4-8` is the model ID to replace when Claude Opus 4.8 code works through the Claude Opus 5 migration checklist on its way to Claude Fable 5.2 (`claude-fable-5-2`). Where the guidance for Claude Opus 4.8 or earlier differs from the Claude Opus 5 guidance, the former applies. Older Opus models add extra steps, grouped as "4.7 or earlier", "4.6 or earlier", "4.5 or earlier" and "4.1 or earlier". Apply every group that includes the current model. Claude Opus 4.5 code takes the first three.